# The anatomy of one turn in a hand-written browser agent

Anthropic's Python and TypeScript SDKs include a browser toolset, currently in beta. A *driver* is your subclass of `BetaAbstractBrowserToolset20260801`, and its *members* are the browser actions it overrides, such as `navigate`. The SDK's tool runner can run the agentic loop for you, but it is optional. Without it, you write the loop, list the driver in `tools`, and answer each member call with `tool_result` (`toolResult` in TypeScript).

Every turn has four stages.

**Request.** The loop sends the conversation to `client.beta.messages.create`.

**Record.** Claude's reply joins the history as `{"role": "assistant", "content": response.content}`.

**Select.** The loop picks out the blocks addressed to the driver. A block qualifies when it is a `tool_use` block and its `toolset_name` equals the driver's. If none qualify, the loop ends.

```python
response = client.beta.messages.create(
    model="claude-opus-5-6",
    max_tokens=1024,
    tools=[browser],
    messages=messages,
)
messages.append({"role": "assistant", "content": response.content})
calls = [
    block
    for block in response.content
    if block.type == "tool_use" and block.toolset_name == browser.toolset_name
]
```

Here `browser` is the driver instance, `client` is the Anthropic client, and `messages` is the history. TypeScript writes the same test as `block.type === "tool_use" && block.toolset_name === browser.toolsetName`.

**Answer.** The calls are handled in order. In Python, `result = browser.tool_result(call)` produces the answer, and in TypeScript it is `const result = await browser.toolResult(call)`. Each returned block goes into a `results` list, which is sent back as `{"role": "user", "content": results}`.

One rule constrains the last stage: once a call fails, the later calls in that turn are answered without being run. Anthropic's example also bounds the whole cycle with `MAX_TURNS = 10`.